Communities of Practice are open forums that Syracuse University created during its Claude rollout, where faculty and staff discuss concerns ranging from academic integrity to mental health. Alongside them, the university launched voluntary AI workshops, which Anthropic's case study says regularly draw 200 to 500 participants per session. Both were meant to bring the broader faculty along. Chief Digital Officer Jeff Rubin said that people are so focused on the students that they forget "we've got to educate the educators."